**Resource usage testing in the plugin-dev guide**

In the command-development skill of plugin-dev (anthropics/claude-plugins-official), the testing guide describes resource usage testing for a Claude Code slash command as a two-terminal exercise. Claude Code runs in debug mode in the first terminal, and the second lists matching processes. The tester then executes the slash command and observes three things: memory usage, CPU usage and process count.

```bash
# In terminal 1:
claude --debug

# In terminal 2:
watch -n 1 'ps aux | grep claude'
```